On her Mac, Aiko tries to add a plugin whose id looks almost like one she already has, differing only in capital letters. Claude Code declines with `"<plugin>" was not installed: it would share its folder with "<other>"`, and she worries that her existing plugin was damaged.

It wasn't: the installed plugin keeps its files. Claude Code refuses when two plugin ids map to the same folder on disk, because installing both would put one plugin's files in the other's folder. Ids collide when they are the same once `.` and `@` are written as `-`. On macOS and Windows, ids that differ only in capitals collide too.

The refusal can come from `claude plugin install`, `/plugin`, or an install suggestion in a session, and it may read `would share its saved data with`. The message itself names the way out.